The installed Sentry plugin has a specific job in setting up the Sentry triage Managed Agents quickstart. The quickstart's CLAUDE.md tells Claude to use it to list the Sentry organizations and projects the user can access, then to ask the user which one is the target. Claude must never guess. When the plugin's `sentry` MCP server has not been authenticated, Claude asks the user to run `/mcp` and sign in.